A coworking chain's developer wants new teammates and new build bots added to the company's Anthropic organization through reviewed pull requests, in place of chat messages to an admin.

The organization resource types of the Anthropic Terraform provider (beta) express that in code. `anthropic_workspace` defines a workspace, and `anthropic_workspace_member` covers its members. For the bots, `anthropic_service_account` defines a service account and `anthropic_workspace_service_account` adds it to a workspace. The same group also includes `anthropic_federation_issuer`, `anthropic_federation_rule`, `anthropic_federation_rule_workspace` and `anthropic_external_key`.

These types need an organization-level credential, such as a login made with `--scope org:admin`, which works only for an organization admin. An Admin API key is narrower: among these types it covers only workspaces, workspace members and external keys. A login or federation profile without `org:admin` can't see service account or federation resources, so a plan that reaches them stops with an error.